What small business owners asked for on the spring tour shaped a set of workflows for Claude, according to Anthropic. By the company's account, these workflows take Claude from running a business's back office to growing the business. Their number stood at 43 with the update that also added 27 integrations, and they are part of the plugin called Claude for Small Business.